A researcher building a model comparison dashboard on Azure has heard about Claude Mythos Preview and wants to add it to the lineup. She assumes that an active Azure subscription is enough, as a first step, to get hold of it.

Access works differently for this model. Claude Mythos Preview is a research preview, and on Microsoft Foundry it is offered to invited customers. Whether it can appear on the dashboard therefore depends on her organization having an invitation.

It is listed apart from Claude Mythos 5.2, Claude Mythos 5.1, and Claude Mythos 5, which Claude in Microsoft Foundry offers with limited availability and only hosted on Anthropic. For Claude Mythos models on Foundry, requests should authenticate with Microsoft Entra ID tokens. Without an invitation, she should plan the dashboard without Claude Mythos Preview.